A price that looks wrong in TRES Finance can be investigated by reviewing that asset's hour-by-hour prices for the day concerned. One sign to look for is a Price Source value of "manual", which means a person overrode the price. The report holding this information is Asset Fiat Values (`DAILY_ASSET_PRICING`), and it is the one recommended for pricing problems by tres-report-advisor, the report-recommending skill in the TRES Finance plugin for Claude Code.